**Q: From what I remember, the ip-legal intake has three confidentiality tiers, and the clean-team one comes up a lot in patent work. Do I have that right?**

Yes. The intake interview of the matter-workspace skill, in the ip-legal plugin of Anthropic's claude-for-legal repository, uses three confidentiality levels: standard, heightened and clean-team. The skill notes that clean-team is common in patent FTO (freedom-to-operate) work. It also says that the heightened level prompts extra care in cross-matter settings. The level is one of the items asked when a matter is created with `/ip-legal:matter-workspace new <slug>`, and the `matter.md` template has a Confidentiality line for it.